A museum runs its own Claude Managed Agents server for an agent that adjusts gallery lighting. The control program only dims the lights when an incoming request says it is allowed, and so far it has never dimmed anything: the requests carry no verdict at all.

The lighting functions are custom tools, which the museum's program executes when an `agent.custom_tool_use` event arrives. The verdict is that event's `evaluated_permission` field. On a self-hosted Claude Managed Agents server, and likewise on Amazon Bedrock, the field is missing unless at least one custom tool of the agent sets `permission_policy`. The museum's tools left it out.

Setting it on a single tool is enough, placed beside `input_schema`:

```json
"permission_policy": { "type": "auto" }
```

An update replaces `tools`, so the museum sends the whole list along with the change.